**Q: I'm drafting a research plan and dreading the weeks of reading before I can design the experiments. Can Claude help with the literature side using real papers?**

Yes. Enhanced literature review while planning experiments and research plans is a common use of the Scholar Gateway connector by Wiley. With it connected, Claude can help you identify, summarize and evaluate relevant literature, either as individual articles or in aggregation. You could ask about one paper, or ask what a body of papers shows when taken together.

The insights come with citations and DOI links to peer-reviewed sources, so you can check them. Scholar Gateway is in Beta, covers Wiley content only, and requires a Wiley subscription that allows AI access.